**I'm new to Claude Code and I dropped a CLAUDE.md into a subfolder of my project. It doesn't seem to be in effect when I start a session from the top. Did I put it in the wrong place?**

The location is fine; the timing is just different. `CLAUDE.md` and `CLAUDE.local.md` instruction files in subdirectories below your working directory aren't loaded at launch. Claude Code loads each one when Claude reads, writes, or edits another file in that subdirectory.

Reading isn't limited to the Read tool. Viewing a file through a Bash command that counts as a read, such as `cat` or `head` run on a single file, triggers the load as well. Until Claude touches a file in that folder in one of these ways, the subfolder's instructions stay out of context.